A wholesale replacement of contract language leaves a client wondering whether the reviewer read the document at all, while a narrowly targeted markup shows the client that the reading was careful. That contrast is the reason given for the tiebreaker "When in doubt, smaller," which governs how large Claude's redlines should be under the `/vendor-ai-review` skill in the ai-governance-legal plugin, published in the anthropics/claude-for-legal GitHub repository.